**Runbook: watching Claude Managed Agents sessions in production**

An operations team runs several agents on Claude Managed Agents, the fully managed harness that runs Claude as an autonomous agent and whose endpoints launched in beta under the `managed-agents-2026-04-01` header. This runbook lists the monitoring tools and the dates on which they appeared.

1. **Subscribe to notifications.** Webhooks were added on May 6, 2026. Their event types included session lifecycle events and vault lifecycle events, so the team can hear about changes both to sessions and to the vaults that hold agent credentials.

2. **Narrow the session list.** From the same date, sessions could be filtered by status. The on-call engineer pulls only the sessions in the state under investigation.

3. **Narrow the event history.** The May 6 update brought more filtering and sorting options, including event filters by type and by creation time. For an incident reported at a known hour, the engineer selects events created around that time and then keeps only the relevant type.

4. **Check the credential type.** Background refresh of vault credentials was also added on May 6, 2026, and it covered `mcp_oauth` credentials. The announcement named no other credential type.

5. **Confirm the platform.** Claude Platform on AWS launched on May 11, 2026. It put the Claude API on Anthropic-managed infrastructure reached through AWS, with AWS billing and IAM authentication. Its native AWS endpoints covered Claude Managed Agents as well as the full Messages API, Files API, Message Batches API, Agent Skills, code execution and tool use. Managed Agents webhooks reached Claude Platform on AWS later, on May 29, 2026, along with multiagent orchestration and self-hosted sandboxes.